Every service at a car-rental company is written in TypeScript, yet the examples that the team found for comparing customer reviews by meaning use Python or `curl`. One engineer proposes a small Python sidecar, and another starts wrapping raw web requests by hand.

Neither is required. Voyage AI by MongoDB, a provider of embeddings (numerical vectors that let code measure semantic similarity), has an official TypeScript client alongside its `voyageai` Python package and HTTP access. Anthropic has no embedding model of its own, so Claude developers get these vectors from a vendor such as Voyage AI.

One setting matters when the credential is a model API key created in MongoDB Atlas: the TypeScript client's `environment` option must be set to this address.

```text
https://ai.mongodb.com/v1
```

The MongoDB documentation describes the option under its TypeScript client heading.